**Handling an answer that cites several kinds of document**

A Messages API request with citations enabled might include a plain text note, a PDF and a custom content document built from content blocks. Claude's single answer can then cite each in a different format, so parsing code should check every citation's `type`. Pages of the PDF come as `start_page_number` and `end_page_number` under `page_location`. Blocks of custom content come as `start_block_index` and `end_block_index` under `content_block_location`. Characters of plain text come as `start_char_index` and `end_char_index` under `char_location`.